Each question that a mechanic types into a boat-engine troubleshooting tool makes the Go server read the same service manual from disk and attach its contents to the request to Claude. The developer would rather send the manual once and point to it afterward.

The Files API on Claude Platform does this. Upload the manual with `client.Files.Upload`, which returns metadata describing the stored file. The `ID` field of that metadata is the `file_id`, the identifier that later Claude API message requests use to reference the file.

```go
f, _ := os.Open("./engine_manual.txt")
defer f.Close()

meta, err := client.Files.Upload(ctx, anthropic.FileUploadParams{
    File: anthropic.File(f, "engine_manual.txt", "text/plain"),
})
// meta.ID is the file_id
```

Save `meta.ID` alongside the engine model for reuse. If the upload was given an expiry, messages that reference it fail once it has expired. `client.Files` requires Go SDK 1.65.0 or later, with no beta header.